To read what a Confluence page said at an earlier point, request that historical version, body included, from `GET /api/v2/pages/{id}/versions/{versionNumber}`. The page's full history comes from the same path without the number, and the most recent edits come first when `sort` is set to `-modified-date`. History is also available for blog posts, footer comments and attachments through their respective `/versions` paths. The confluence-api skill in Anthropic's claude-tag-plugins repository groups these Confluence Cloud calls as its Versions endpoints, led by `GET /api/v2/pages/{id}/versions`.